# A Python pre-send step that keeps late results first

In the Claude Messages API, a late result is a `tool_result` block sent for an async tool call that was first answered with `status: "running"`. The ordering rule for sending one is results first, everything else after. A request that breaks the rule is refused before Claude is called, with a 400 `invalid_request_error` whose message includes `` `tool_result` blocks must come before other content ``.

An application can enforce the rule while it builds the request. The plain Python function below takes the `user` messages queued since Claude's last response, each with a list of blocks as `content`, and returns one correctly ordered message.

```python
def results_first(pending_user_messages):
    blocks = [b for m in pending_user_messages for b in m["content"]]
    results = [b for b in blocks if b["type"] == "tool_result"]
    others = [b for b in blocks if b["type"] != "tool_result"]
    return {"role": "user", "content": results + others}
```

It flattens all the queued messages on purpose. The API merges consecutive `user` messages, so content in the message right before a late result counts as coming before it, and sorting each message separately would miss that case.

This test covers the simplest failure, text followed by the late result in a single message:

```python
def test_text_moves_behind_late_result():
    note = {"type": "text", "text": "Summarize when the crawl is done."}
    late = {"type": "tool_result", "tool_use_id": "crawl_call_id",
            "status": "completed", "content": "Crawled 212 pages."}
    fixed = results_first([{"role": "user", "content": [note, late]}])
    assert fixed["content"] == [late, note]
```

The `tool_use_id` value is a placeholder for the `id` of the call's `tool_use` block. Swapping the two blocks, as the test asserts, is the whole fix for that message: the note is kept and the error goes away.